**`temperature`, `top_p` and `top_k` in Claude API version `2026-10-21`**

`temperature`, `top_p` and `top_k` are the sampling parameters of the Claude Messages API, and API version `2026-10-21` removes them. A Messages request or Message Batch request that sends any one of them returns a 400 error, even when the value sent is the parameter's default. All three have to be taken out of requests. The latest major versions of the Anthropic SDKs and of the `ant` CLI no longer have these parameters at all.